# Code review: header handling in an MCP Streamable HTTP client

This review covers a client for the MCP Streamable HTTP transport, revision 2026-07-28. A captured resource read carried these MCP headers and these body fields:

```http
MCP-Protocol-Version: 2026-07-28
Mcp-Name: config.json
```

```json
{
  "method": "resources/read",
  "params": { "uri": "file:///projects/myapp/config.json" }
}
```

**Comment 1: `Mcp-Method` is absent.** The client sets it only for tool calls, but the header is REQUIRED on all requests. Its value mirrors the JSON-RPC `method` field, so a tool call sends `Mcp-Method: tools/call` and this request needs `resources/read`.

**Comment 2: `Mcp-Name` was shortened to a file name.** For `resources/read`, the header carries the resource URI found in `params.uri`. The corrected pair is:

```http
Mcp-Method: resources/read
Mcp-Name: file:///projects/myapp/config.json
```

**Comment 3: `x-mcp-header` support sits behind an optional setting.** A server uses that schema annotation to have a tool parameter copied into an `Mcp-Param-{name}` header. The feature is optional for servers only. A Streamable HTTP client MUST support it and MUST mirror the designated values whenever a tool definition includes the annotation. The permission to ignore it applies to clients on other transports, so this project's stdio code path MAY skip it while the HTTP path may not.

**Comment 4: missing arguments produce empty headers.** The draft searches the arguments for any key with a matching name and sends a blank header if it finds none. Extraction is defined more narrowly: read the value at the exact path of the annotated property, following the chain of `properties` keys that leads to it. When the call arguments hold no value at that path, the header is omitted.